**Q: I'm benchmarking Claude Sonnet 4.6 against Claude Sonnet 5 and set both to high effort. Same name, so it's a fair comparison, right?**

Matching names does not give you matching settings. The effort parameter, which tunes intelligence against token spend, maps differently across these two models. As a rough guide, Claude Sonnet 5 at `medium` is comparable in intelligence to Claude Sonnet 4.6 at `high`. Claude Sonnet 5 at `high` is comparable to Claude Sonnet 4.6 at `max`.

Your current setup therefore runs Claude Sonnet 5 at roughly the intelligence of Claude Sonnet 4.6 at `max`, against a baseline at `high`. When benchmarking, match the models by observed thinking length rather than by effort name. Treat the mapping as an approximate starting point for migration.